**Q: I just installed Anthropic's Small Business plugin and want help with leads. What do I need to connect for finding new leads versus sorting the ones I have?**

Those are two skills with different requirements, according to the connector map that the plugin's `smb-router` skill uses to avoid recommending something that would partially fail. A connector is a link between Claude and one of your business tools.

To find leads, `lead-finder` needs Apollo or Clay for its connected path and can also use HubSpot. With no connectors, it works from web research plus a customer CSV.

To sort existing leads, `lead-triage` needs HubSpot. It can optionally draw on Apollo, Calendar, Clay, and Gmail or Microsoft 365. Without connectors, you paste or upload a lead list instead.